A hospital's chief operating officer is drafting next year's priorities and wants to know whether software that can carry out tasks on its own would mainly serve doctors, or patients and administrative staff too.

Asked at Anthropic's "The Briefing: Enterprise Agents" what was ahead for healthcare and AI, Seth Hain, SVP of R&D at Epic, said there is "an immediate opportunity for agentic AI to help every patient, clinician, and health system operator." He gave an example for each group. Patients could get medical questions answered in MyChart, which Epic makes for lab results, scheduling and messaging with doctors. Clinicians could receive insights at the point of care, based on the conversation in the exam room. The back office could see increased automation. Hain stressed that all of this would run on the same integrated platform.